**If Claude Code refuses my pull request ultrareview over GitHub access, have I lost a free run? And why does it check at all?**

You lose nothing: a refused launch spends no free run and bills no usage credits.

The check exists because of how a PR review works. When you run `/code-review ultra <PR#>` or `claude ultrareview <PR#>`, ultrareview clones the repository in the cloud using the GitHub account connected to your Claude account. Before creating the cloud session, Claude Code asks the server whether that account can reach the PR's repository. If it can't, the cloud clone would fail, so Claude Code refuses the launch. Versions before v2.1.248 didn't make this check before launch.